Three failures out of five test commands are the intended result of the first session in the NVIDIA OpenShell quickstart for Claude Managed Agents, so those errors are no reason to relax `policy.yaml`. Falling back to default values would weaken the sandbox, since the default for `enforcement` and the default for `compatibility` each allow violations to pass. For that reason Claude is instructed to leave `enforcement: enforce` and `compatibility: hard_requirement` in place. The instruction comes from the ground rules of the `openshell-sandbox` skill in anthropics/claude-quickstarts.